The registering company, meaning the company that gave a customer its `OrganizationId` for an Enterprise Frontier Safeguards (EFS) S3 bucket, takes the place of the Claude Console and Anthropic for that customer. It registers the bucket and presses "Test setup", the check of the finished setup. To do so it needs three things ahead of the CloudFormation deploy: the AWS account's ID, the bucket's name and the AWS region. Once the deploy is complete, the customer tells it so.